**Q: I've written a big block of design rules for Claude. Wouldn't the simplest thing be to put it all in the system prompt and leave it there?**

Anthropic argues against that in "Improving frontend design through Skills", published November 12, 2025. A system prompt goes along with every request, so debugging Python, analyzing data or writing emails would all carry your frontend design context even though those tasks have no use for it. Anthropic also says that too many tokens in the context window can degrade performance, and calls it extremely important to keep the window lean and focused. Its alternative is a skill: a document of instructions that Claude loads on demand when a task needs it, rather than on every request.